Social Media & Scheduling - Automations.app, a plugin in the Claude marketplace, takes one piece of starting material and expands it into two weeks of social media posts, according to its listing. Three kinds of starting material are named there: a website URL, an article, or a launch. Any one of the three can serve as the basis for the two-week run of posts.